**Serving many users, or reopening an older conversation, with the Claude Agent SDK**

A multi-user app built on the Claude Agent SDK may keep one session (conversation history) per user. Picking the most recent session in the directory, which is what the continue option does, can't select a particular user's conversation, and it also can't reach an older session. Both cases call for identifying the session explicitly. Capture the ID of each session you may need again, then pass the right ID to the `resume` option.